During a live setup call with an auction house, an engineer at a lot-description service watches AWS answer `ConflictException`. He had just linked the auction house's Amazon Bedrock project to its user profile and was trying to attach an S3 bucket and KMS key. He considers deleting the project and starting over.

That isn't needed. His company is onboarding the client to Enterprise Frontier Safeguards (EFS), the program that keeps retained Claude prompts and responses in storage the customer controls. When `aws bedrock put-project-data-retention-storage` returns a `ConflictException`, Anthropic's approval has not yet arrived at AWS. The remedy is to let a few minutes pass and run the same command again. Once the bucket and key are saved, he moves on to enrolling the project in EFS with `put-trusted-access-program-project-enrollment`.